# How an agent's history grows, and who sees each version

An agent in Claude Managed Agents (beta, header `managed-agents-2026-04-01`) is a reusable configuration with a numbered history. The history records real changes only. An update that alters the configuration generates a new version, while an update that leaves everything as it was returns the existing version and adds no entry.

The record can be read in full. In Python, the SDK can walk through all pages of the paginated result:

```python
for version in client.beta.agents.versions.list(agent.id):
    print(f"Version {version.version}: {version.updated_at.isoformat()}")
```

A new entry in this history does not spread to other agents. One agent can name another in the `predefined_agents` list under `subagents` or `workflows` of its `multiagent` block, and that reference holds a single version. It is fixed at two moments: when the listing agent is created, and when an update to the listing agent includes the list. Omitting `version` from the reference selects the latest version at such a moment and nothing later. If a data-cleaning agent moves from version 4 to version 5, a reporting agent that referenced version 4 continues to delegate to version 4 until the reporting agent is itself updated so that its list references version 5.

Archiving closes the history to further changes. After `client.beta.agents.archive(agent.id)`, the agent is read-only, the API rejects updates to it, and the step cannot be reversed. Sessions that already exist keep running, and new sessions cannot reference the agent. The response gives the archive time in `archived_at`.